**How do I let a federated workload read flagged messages?**

*I've never touched the Safety Cases API. What does the Workload Identity Federation rule need, and can any teammate set it up?*

Give the rule the `flagged_messages:read` OAuth scope. It grants access to the Safety Cases API endpoint that reads a flagged message, from any workspace in the organization.

Setup is restricted in three ways. The rule's service account must hold the `admin` organization role. The rule has to be created in the Claude Console by an organization admin. Afterward, editing the rule or changing its issuer's signing keys is limited to organization admins as well. A teammate who isn't an organization admin therefore can't create or edit the rule.